**How much faster does Super Teacher build things with Claude?**

For many of Super Teacher's projects, development time dropped from weeks to hours, according to Anthropic's case study on the company. The claim is limited to "many" projects and is not made for every one. Super Teacher, an AI tutoring platform for elementary schools, has Claude generate initial code for educational games and interactive components, and its engineers then review that code. Founder Tim Novikoff gave a spelling game as an example: an engineer described it to Claude and had it 80% complete within hours, instead of coding for weeks from scratch.